**Q: I assumed that callers of a beta method in the Anthropic Python SDK must supply the `anthropic-beta` value themselves. True?**

Not for the method's own beta. The CLAUDE.md guide of anthropics/anthropic-sdk-python says beta headers are added at the method level: a method for a beta API adds that API's `anthropic-beta` value by default. The value is joined with the caller's `betas`, and the caller's `extra_headers` override it. A helper that uses a feature behind a beta adds the value in the same way, merged with the caller's. The guide sets one limit for contributors: don't opt the caller into a beta that the call doesn't need, because a beta changes how the API behaves.